Getting a real Zoom meeting running inside a web page begins with the page fetching a Meeting SDK signature from its backend. Next come three calls in order: `ZoomMtgEmbedded.createClient()`, then `client.init({ zoomAppRoot })`, then `client.join({ signature, sdkKey, meetingNumber, userName, password })`. Last, the app applies its layout, style and customize options around the container holding the embedded meeting. The `zoom-meeting-sdk-web` skill in the partner-built Zoom plugin presents this sequence as the minimal architecture for Zoom Meeting SDK Web Component View.